When can an application display the pages that a streamed web search returned? In Anthropic's Claude Messages API example with Claude Opus 5.6, the results were present as soon as their block opened. There was nothing to accumulate: no `content_block_delta` events followed, and `content_block_stop` came directly afterwards. The handler therefore reads the `content` array inside the `content_block_start` event, for the block whose type is `web_search_tool_result`.